The on-call engineer for a customer-support analytics team sees that the company's Zoom listening bot keeps reconnecting and eventually giving up, even after its retry settings were raised. He asks what else could be behind it.

For frequent reconnections of a Real-Time Media Streams (RTMS) bot, the partner-built Zoom plugin's RTMS Bot guide, in Anthropic's knowledge-work-plugins repository, recommends two checks that go beyond configuration values.

He should monitor server resources, specifically CPU, memory and network. He should also check for rate limiting, which the guide ties to too many connection attempts. These follow the guide's first two fixes for the same symptom, increasing `reconnect_max_attempts` (for example, 5 instead of 3) and increasing `reconnect_base_delay_ms` if the network is slow.